For a modern cloud ERP (enterprise resource planning) or QMS (quality management system), the usual way to connect is to build a thin MCP wrapper over the vendor's documented API. Wrapping the whole API is not the goal; the wrapper exposes just the entities the skills require. In the custom-connector skill of Claude for Manufacturing, this path is Tier 3 of the access ladder, the scoped custom wrapper.